**On-call decision guide: escalate, upgrade or retry after axt-verify exits**

Use this guide when `axt-verify` finishes checking your Access Transparency transparency log, the signed append-only event record that is in beta on Claude Platform. A checkpoint is the log's signed commitment to its entries, and an inclusion proof shows that one event is among them.

**Status `0`: no failure.** Events classed as not logged, and events that `run` left pending, are listed without failing the job.

**Status `3` from `events FILE`: retry.** The command waited up to a minute for a checkpoint covering a pending event, and none was published. Run it again later. Once the same event shows as not yet covered on two runs a day or more apart, stop retrying and escalate as for status `1`.

**Status `1`: check two upgrade cases, then escalate.**

- *Did every new event fail because its inclusion proof does not reproduce the signed root hash?* Your release may not rebuild the newest leaf version, the format of the log's entries. Rule that out first.
- *Did a checkpoint signature fail?* Compare the 8-hex-digit key hashes in the output, printed for each signature on the checkpoint and for the trusted key that lacked a valid one, with Anthropic's published key fingerprints. An upgrade is the answer only when the checkpoint has the hash of the ECDSA key signing on the run date and your release trusts another ECDSA key. A hash missing from the published table is a security finding. The ML-DSA-65 key's hash, present on checkpoints signed from February 5, 2027, can explain the failure only if that key is built into your release.

Everything else under status `1` is a security finding, which should not be handled like a transient error. Keep the state file and the output, and send a report to your Anthropic account representative or Anthropic support.